The Computer Toolset Quickstart from Anthropic is launched with `python run.py "<task>"` in Python or `npm run start -- "<task>"` in TypeScript. The whole command line is taken as the task for the model. The two scripts differ on one point: `run.ts` reads no options, so even `--help` goes to the model, while `run.py` answers `--help` itself.

```bash
python run.py "Open a terminal, run date, and tell me today's date and time zone"     # Python
npm run start -- "Open a terminal, run date, and tell me today's date and time zone"  # TypeScript
```